**409 when deleting a classic project**

*Delete project in the Compliance API gives me a 409. I thought it cascaded to the chats. Claude Enterprise, classic project.*

It doesn't cascade for a classic project, the kind that bundles chats. While any chat is still attached, the project cannot be deleted, and the API answers 409 with the error type `invalid_request_error`:

```json
{
  "error": {
    "type": "invalid_request_error",
    "message": "The \"claude_proj_01KGp4eZNug9ri4kE35RSppq\" project cannot be deleted as it has chats attached to it. Delete or detach all chats, and try deleting the project again."
  }
}
```

The message names the fix: delete or detach every chat in the project, then send the project delete again.